# Troubleshooting the self-hosted Agent Proxy in a Kubernetes pod

These entries cover Claude Code's self-hosted Agent Proxy (public beta) when it runs in a pod. The proxy starts with the `run` command, and its `doctor` command checks the setup.

## `doctor` fails its login check

**Cause:** The image has no account entry for the proxy's user ID.

**Fix:** Create the user in the Dockerfile and rebuild:

```dockerfile
RUN useradd --uid 10001 --user-group --create-home --home-dir /var/lib/agent-proxy agent-proxy
```

## `doctor` refuses the Agent Proxy key file

**Cause:** The key's Secret is mounted at `/etc/agent-proxy/agent-proxy-key`. A Secret volume presents linked files, and `doctor` refuses them at that path.

**Fix:** Mount the Secret somewhere else, and tell the proxy where the key file is:

```yaml
env:
  - name: SELF_HOSTED_AGENT_PROXY_KEY_FILE
    value: /etc/agent-proxy-key/agent-proxy-key
volumeMounts:
  - name: key
    mountPath: /etc/agent-proxy-key
    readOnly: true
```

## `run` refuses a folder at start

**Cause:** The image holds Claude Code (v2.1.352 or later is required), and `run` downloads the proxy's binary into `$XDG_DATA_HOME`. Another user can write to a folder on that path, as happens with the top folder of an `emptyDir`.

**Fix:** Use a path whose folders no other user can write.

## The Service's address no longer matches the certificate or hosts entries

**Cause:** The Kubernetes Service was deleted and created again, and a new Service can get a new IP address.

**Prevention:** When the IP address appears in the listener certificate or in the runners' hosts entries, create the Service before those, and keep that same Service afterward.